**CreateDeployment accepts optional session settings**

CreateDeployment, in Claude Managed Agents (beta, header `managed-agents-2026-04-01`), supports optional session config the same way CreateSession does. That includes `resources`, `vault_ids` and `budget`. A `budget` given here is copied onto each session the deployment fires. Its `amount` is in cents, so the example caps every fired session at $25.00.

```json
{
  "agent": "agent_abc123",
  "environment_id": "env_abc123",
  "vault_ids": ["vlt_abc123"],
  "budget": { "type": "limit", "max_list_cost": { "amount": "2500", "currency": "USD" } },
  "schedule": { "type": "cron", "expression": "0 20 * * 5", "timezone": "America/New_York" }
}
```